**Tractor repairs that last all harvest day**

A farm-equipment dealer offers a repair assistant built on Amazon Bedrock. Mechanics in the field trade messages with it from dawn to dusk and complain when it halts to shorten the conversation. The developer needs the shortening to happen out of sight and must confirm that the chosen model allows it.

The matching feature is background compaction, which writes the summary in a parallel request and swaps it in on arrival. On Amazon Bedrock it is a beta of the Messages API, enabled by `compact-2026-09-04`, and 11 models are listed:

| Family | Versions |
| --- | --- |
| Claude Fable | 5.1, 5 |
| Claude Mythos | 5.1, 5 |
| Claude Opus | 5.5, 5, 4.8, 4.7 |
| Claude Sonnet | 5.5, 5 |
| Claude Haiku | 5.5 |

Amazon Bedrock (bedrock-runtime) is listed separately with its own set of models, so this table doesn't describe it.